# Questions and answers: Alex Devkar's views on Claude Tag at Carvana

Alex Devkar is SVP of Engineering and Analytics at Carvana, the online car retailer. These answers summarize what he said in Anthropic's Carvana case study about Claude Tag, the AI agent that Carvana runs in Slack.

**Why did access controls matter to him?**
Devkar said that Claude Tag gives Carvana the flexibility to provide teams with the data they need while keeping appropriate controls in place. He added, "Previously, we would have had to build and maintain those protections ourselves." Claude Tag can run under its own scoped identities, and Carvana used separate ones to give individual teams their own slice of its cloud data warehouse.

**What did he say about cost?**
His cost claim concerns scheduling. Some Carvana teams run Claude Tag hourly against pipelines and feature flags. Devkar said this is cheaper than continuous monitoring and also helps engineers keep their attention on higher-priority work.

**Which feature won him over?**
Bundles did. A bundle is a packaged set of instructions, tools and access scoped to one team's use case, and it can be dropped into a single Slack channel. He called bundles "one of Claude Tag's most valuable capabilities."

**Where does he see the work heading?**
Devkar described a more collaborative environment, in which product managers and engineers go together from spotting a bug or proposing an idea to developing and shipping a solution.

**What did he call the key to that "multiplayer" environment?**
The key, he said, is that the work can start in the tools where teams already collaborate, so that not every step requires someone to open a code editor.